Connecting a gateway, cloud role, or authorization server to Claude Tag takes one of two kinds of account: an organization Owner, or an admin with full Claude Tag management permission. That person opens the admin settings, finds **Claude Tag** in the sidebar, and selects **Federated agent access**. The direct address is `https://claude.ai/admin-settings/claude-tag/federated-cloud-access`. If the organization's compliance configuration excludes federated agent access, this entry doesn't appear in the navigation.